Suggestions for improving Claude Code usage appear at the bottom of the usage report, numbering from one to four. Each one must point to particular rows in the data, and each is written as a `<div class="callout">` element. While adding them, Claude leaves the structure of the page's existing sections as it is. Anthropic's session-report skill marks the spot for these suggestions in its template with the comment `<!-- AGENT: optimizations -->`.